Thousands of Indian direct-to-consumer (D2C) brands, reachable through a single integration: that is the coverage Razorpay claims for its Claude marketplace offering. The stores involved run on Shopify, on Fynd and on other commerce platforms, so by Razorpay's description a shopper works through one integration across stores on several platforms. The offering that makes this claim is Shop by Razorpay.